**Q: What does `alwaysLoad: false` do on an MCP server in Claude Code?**

It puts that server's tools behind tool search. Claude Code 2.1.287, released October 1, 2026, changed the setting so that it defers all of the tools of the MCP (Model Context Protocol) server it is set on. The setting belongs in the server's config:

```
alwaysLoad: false
```

A related improvement arrived in version 2.1.288 (October 2, 2026) for cloud sessions: the first turn of a new conversation no longer waited for a stdio MCP server whose config sets `alwaysLoad: false`.